**Plugins get installed while chats are running. Can their tools appear in the request without costing earlier reasoning?**

Yes, under a specific condition. Preserved thinking on the Claude API checks that the conversation before a replayed `thinking` block, tools included, is unchanged. A newly added tool passes that check when it is marked `defer_loading: true` and nothing has referenced it yet:

```json
{
  "name": "plugin_lookup",
  "description": "Look up a record through the plugin",
  "input_schema": {"type": "object"},
  "defer_loading": true
}
```

Both parts count: the allowance applies to deferred tools, and only to unreferenced ones. Keep at least one non-deferred tool in `tools` as well (a tool search tool counts). With every tool deferred, the request returns a 400 unless it sends the `inline-tools-2026-09-15` beta header and `messages` holds a `tool_addition` block.